**Guarding against data exfiltration through MCP tool calls**

Data can leave through the inputs of a tool call, whether by malice or by accident. The Model Context Protocol (MCP) counters this by letting the user see those inputs before anything is sent to the server. Sensitive operations get an additional safeguard, a prompt asking the user to confirm. In MCP version 2026-07-28 both measures are SHOULD-level security considerations, and they belong to the MCP client.